A container that crashed silently on AWS Bedrock AgentCore was traced to permissions attached in the wrong place: CDK had put its policies on `AmazonBedrockAgentCoreSDKRuntime-*` when they belonged on `claude-code-agentcore-role`. Giving the Makefile's `deploy-infra` target default values for `AGENTCORE_ROLE_NAME` and `VPC_ID` resolved it. CLAUDE.md in Anthropic's archived riv2025-long-horizon-coding-agent-demo files this incident as the IAM role mismatch, issues #20-21.